**Cutting over to a new Claude Managed Agents environment tonight.** Some long sessions are mid-task on the old one. Is there a way to close the door to new sessions without disturbing those?

Archive the old environment:

```
POST /v1/environments/{id}/archive
```

Archiving makes the environment (the reusable template that containers are spun up from) read-only. From that point a new session cannot reference its `environment_id`, while the sessions that are already on it continue. Point your session-creation code at the new environment's ID first, since anything still passing the old one will be unable to use it. Be certain before you send the request, too: archive is a terminal state with no unarchive, so it can't be your rollback path if the cutover goes badly.